Suppose a rival bakery has posted two job ads. The owner of a neighborhood bakery wants to know whether that means a new shop is coming, and whether anyone will cut her prices in response before she has thought it over.

The marketing-monday skill in Anthropic's Small Business plugin gives Claude firm rules for its competitor scan. Everything is dated, and observed facts are labeled separately from inferences. The job ads are an observation; an expansion would be an inference, and an inference is never presented as an observation. Only material changes carry into the weekly brief. A quiet week is reported as quiet, in three lines with no padding, so that a week with real news lands hard. Nothing acts on the intel, either: a price move or a campaign is the owner's decision.